On the dashboard of a ski resort's concierge chat, the startup delay looks excellent: the developer stops a timer at the first token that comes back from the Claude API. Guests still report watching a spinner. The dashboard is recording time to first token (TTFT), the delay from sending a request until the response starts with a token of any kind. A thinking token is enough to stop that clock, even though it gives the guest no answer yet.

The number is accurate, but it describes a different moment from the one guests notice. Their wait is time to first visible output, which ends at the first text or the start of a tool call. When the model thinks first, that moment comes only after thinking is done. The developer keeps the TTFT timer and adds a second one that ignores thinking tokens.